**Q: I typed out a list of variant names by hand in the Anthropic Rust SDK, and the generated code has the same names. I also left a long comment on a private function. Will a reviewer object to either?**

Possibly both. Under REVIEW.md in the anthropic-sdk-rust repository, a hand-written list of fields, variants or names that generated code also carries is an Important finding when a missed member would cause a bug and there is no tripwire test, meaning a test that trips when a member is missed. Both conditions have to hold.

The comment is flagged as Important if it restates the code, or if it runs past three lines on a symbol that is not public.